**Auto mode's classifier and Claude Code subagents**

The auto mode classifier in Claude Code is a background reviewer of commands and protected-directory writes, and it covers subagents when the main conversation is in auto mode. It judges each subagent tool call against the main conversation's block and allow rules. It has a second job as well: once a subagent that Claude launched with the Agent tool finishes, the classifier reviews what the subagent did and its final report before that report is delivered. Agent team teammates are excluded from this end-of-task review.